**Our managed settings force everyone to sign in through Claude apps gateway, so Claude Code never sends analytics to Anthropic from those laptops. Correct?**

There's a gap before the first sign-in. While a developer is signed in to a Claude apps gateway, the Claude Code CLI disables its own usage analytics and error reporting. Until that first sign-in happens, the CLI still sends startup events to Anthropic, and this holds even on machines whose managed settings force gateway sign-in. To keep those startup events off as well, deliver `DISABLE_TELEMETRY` in the same client-side managed settings that force gateway sign-in. Client-side managed settings are the ones you deploy to the device itself, so they are in place before the developer has signed in.